**I've been avoiding extra MCP servers in Claude Code because I thought each one dumps all its tool definitions into my context. Is that how it works?**

With tool search on, it isn't. Tool search is the Claude Code feature, enabled by default, that holds back the definitions of MCP (Model Context Protocol) tools until Claude actually needs them. When a session starts, just the tool names and the server instructions are loaded. Connecting more servers therefore has only a minimal effect on your context window.

There are exceptions where tools load upfront: tool search may be off, a tool may be marked to load upfront, or a server may be exempt from deferral. Microsoft Foundry deployments hosted on Azure don't support tool search either.